**Decision guide: does a task match the New Relic plugin's listing?**

A Claude Code user who is considering the New Relic plugin can compare the job at hand with what the plugin's marketplace listing claims. Three questions cover it.

**Is the task one that the listing names?** Match the situation to the stated capability.

- An alert needs attention: the listing says the plugin lets users respond to alerts.
- Something is wrong in Kubernetes: debugging Kubernetes is on the list.
- The question is about cloud spending: the listing includes analyzing cloud costs.
- A query has to be written in NRQL, the New Relic Query Language: writing NRQL queries is a named capability.
- The concern is performance as seen in APM, meaning application performance monitoring: the listing offers investigation of APM performance.

A task outside these five is not mentioned in the plugin's description.

**Is the relevant data New Relic telemetry?** According to the listing, the plugin does this work using New Relic telemetry data. That is the only data the description names.

**Is the work meant to happen in Claude Code, at the terminal?** The plugin is presented as "New Relic observability intelligence for Claude Code", and its listing places all five activities in the terminal.

When all three answers are yes, the task fits what the listing describes. The entry can be found in the Claude plugin marketplace under the name New Relic, at claude.com/marketplace/plugins/newrelic.